# Postmortem: the self-hosted server that called itself

**System.** Self-hosted Claude Managed Agents on the Docker Compose development stack.

**Background.** The stack involves two API keys. In `.env`, `ANTHROPIC_API_KEY` holds a Claude API key from the Claude Console, which the server spends on model calls. `CMA_SERVER__API_KEY` is the generated server API key that applications send to the self-hosted server.

The `ant` CLI goes to the hosted service unless told otherwise, so the developer had prepared a terminal for it:

```bash
export ANTHROPIC_BASE_URL=http://127.0.0.1:8400
export ANTHROPIC_API_KEY=$(grep '^CMA_SERVER__API_KEY=' .env | cut -d= -f2)
```

In that terminal, `ANTHROPIC_API_KEY` therefore meant the server API key, not the Claude API key.

**What went wrong.** The developer later typed `docker compose up` in the same terminal. Compose passed the exported variables to the server, which then called itself instead of the Claude API.

**Recovery.** The stack was brought up again with the shell's Anthropic variables removed, and the log of the `cma-server` service was followed:

```bash
env -u ANTHROPIC_BASE_URL -u ANTHROPIC_API_KEY -u ANTHROPIC_AUTH_TOKEN \
  docker compose up --build -d
env -u ANTHROPIC_BASE_URL -u ANTHROPIC_API_KEY -u ANTHROPIC_AUTH_TOKEN \
  docker compose logs -f cma-server
```

When `msg="cma-server listening"` showed up, Ctrl+C ended the log view.

**Actions.**

1. Keep one terminal for `docker compose` and a second for `ant`.
2. Prefix automated Compose commands with the three `env -u` options.
3. Watch for the opposite mistake in tooling whose shell doesn't keep variables: each `ant` command there must set `ANTHROPIC_BASE_URL` and `ANTHROPIC_API_KEY` again, or it reaches the hosted service.